**A checklist for vanishing cache hits**

Long troubleshooting sessions at a 3D-printing service keep losing their prompt cache. Reviewing the Claude API agent's harness, the developer finds three habits: it writes the current printer status into the system prompt, drops to a cheaper model for log parsing, and registers slicer tools only once a file is uploaded.

Each habit invalidates the cache by itself. Over a long run, the system prompt, the model and the tool list all need to stay unchanged mid-session. Each has a workaround:

- **Status updates:** append a `{"role": "system", ...}` message to `messages[]` (no beta header, supporting models only), or use a `<system-reminder>` text block in the user turn on other models.
- **Log parsing:** spawn a subagent on the cheaper model, which on Managed Agents is a `multiagent` roster entry.
- **Slicer tools:** use tool search, which appends schemas and preserves the prefix.